`X-RateLimit-Reset` and `Retry-After` are the headers Zoom adds when a rate limit is hit and the API answers HTTP 429 Too Many Requests, according to the Zoom Plugin's rate-limits reference. `X-RateLimit-Reset` comes with a per-second or per-minute limit and holds a Unix timestamp of when the limit resets. `Retry-After` comes with a daily limit and holds an ISO8601 datetime of when to retry. A per-second example:

```
HTTP/1.1 429 Too Many Requests
X-RateLimit-Category: Light
X-RateLimit-Type: QPS
X-RateLimit-Limit: 80
X-RateLimit-Remaining: 0
X-RateLimit-Reset: 1705312800
```